**Worked example: one email handled by a Tasklet agent**

Tasklet is a business automation product in which every agent is a long-lived Claude conversation. This illustration follows an agent asked to handle incoming email, using the three core capabilities that Anthropic's case study describes.

1. **A trigger fires.** Triggers start an agent automatically, either on a schedule or on an event such as a new email, a webhook or a calendar entry. Here a new email arrives.
2. **Connections supply reach.** The agent reads the message, looks up the sender in a CRM, drafts a reply, checks a calendar and updates a spreadsheet. It can draw on 3,000+ pre-built integrations or on MCP (Model Context Protocol). For an HTTP service with no ready integration, Claude can read the API documentation on the fly and build a working connector.
3. **Computer use is the fallback.** If one of the systems has no API, Claude spins up a browser in a cloud virtual machine and navigates the web interface directly.

A single task like this might involve dozens or hundreds of tool calls, so a small shortfall in reliability per step becomes a large shortfall in the success rate of the whole workflow.

Each LLM call along the way went to a Claude model at the time of the case study. Standard business workflows used Claude Sonnet 4.6, and users with complex, multi-step reasoning could step up to Claude Opus 4.6 with extended thinking.

Nobody is watching while the agent works. Tasklet's team found Claude particularly reliable in unattended operation, taking careful, considered actions when uncertain. CEO Andrew Lee noted, "Safety and reliability matter a lot when agents are running autonomously without human oversight."